**Working on a travel-industry CRM through conversation with Claude**

Travel agencies, tour operators and DMCs are the businesses that the CRM called itinovo is designed for. People who use it can carry out their work on it in conversation with Claude, for example asking Claude to turn a client's request into a draft quote. The plugin that makes this possible is listed in the Claude marketplace under the name itinovo CRM.